**Service workers, redirects and sockets: three follow-up tasks**

After adding request interception to a browser driver for Claude, three kinds of traffic remain. Service workers should be blocked. Redirect hops and WebSocket handshakes each need a hook able to see them. For handshakes, `wss://example.com` would be refused by Anthropic's example URL check, `isAllowed()` (Python: `is_allowed()`), which rejects `ws://` and `wss://`. Map them to `http://` and `https://` beforehand:

```typescript
// isAllowed is the check that the URL policy calls
function socketAllowed(url: string): boolean {
  return isAllowed(url.replace(/^ws:\/\//, "http://").replace(/^wss:\/\//, "https://"));
}
```

These tasks fill the blind spots of Playwright's `context.route` hook in the browser toolset, in beta in Anthropic's TypeScript and Python SDKs.